**Diagnosing a misunderstanding before teaching: how Claude Opus 5.5 approaches a confused learner**

A person can know the pieces of a subject and still lose the thread at one particular step. Claude Opus 5.5 handles this situation by tracing the confusion to its source. The Claude Academy use case "Map your understanding and build lessons from the gaps," listed as a 20-minute personal task in Claude, is built on that ability: the model charts what the learner already grasps, identifies the misconception hiding underneath, and creates personalized learning experiences around it.

The order of operations matters. Opus 5.5 holds off on explaining until it has asked diagnostic questions, which are questions meant to reveal what the learner knows. The answers show where the reasoning is solid and where it fails. Once the specific breaking point is found, the explanation is built outward from that gap.

One conversation can then yield three artifacts, meaning finished pieces the learner keeps:

- An **interactive lesson** centered on the misconception that the diagnosis uncovered.
- A **workbook** that applies the concept to the learner's own data.
- A **concept map** that connects the idea forward to related ones.

This is a long sequence, running from questions to explanation to three separate deliverables. Opus 5.5 stays persistent through all of it, and its writing keeps pace. The explanation, the lesson, the workbook and the map share one consistent voice, calibrated to the level at which the person actually understands the material.